# Checklist: a pull request workflow with Slack in Claude Code

This checklist covers a workflow in which Claude Code pushes a pull request, shares its URL in Slack and tracks the review. MCP is the open standard through which Claude Code connects to servers such as Slack's.

- [ ] **Supply OAuth client credentials for Slack.** Some MCP servers, Slack among them, don't support Dynamic Client Registration. Claude Code 2.1.30 (February 3, 2026) added pre-configured OAuth client credentials for that case. Pass the `--client-id` and `--client-secret` flags to `claude mcp add`.

- [ ] **Confirm that Slack posting is configured through MCP tools.** In 2.1.20 (January 27, 2026), the `/commit-push-pr` skill was changed to post PR URLs to Slack channels automatically. That posting depended on being configured via MCP tools.

- [ ] **Watch the prompt footer for review progress.** Version 2.1.20 added an indicator for the current branch's PR, drawn as a colored dot with a clickable link. It distinguished draft, pending, changes requested and approved.

- [ ] **Look for purple after the merge.** A purple status indicator for merged pull requests came with 2.1.23 (January 29, 2026).

- [ ] **Clear out tasks that no longer apply.** The `TaskUpdate` tool gained the ability to delete tasks in 2.1.20, the same release that opened the `/copy` command to all users.

The newest item here is the credential support, so the complete checklist assumes Claude Code 2.1.30 or later.